An IT administrator at a logistics firm manages an Enterprise organization for Claude. A developer tells her that on his personal Pro plan, a connected server stopped halfway through a job and showed him a form, and he asks why his work account has not done the same.

What he saw was MCP elicitation, the ability of a Model Context Protocol (MCP) server to pause a call and ask the user for input. According to the Claude changelog, when elicitation became generally available on Pro, Max, and Ultra plans, it was still rolling out to Team and Enterprise organizations. An Enterprise account could therefore lag behind a Pro account at that point. The administrator also has to check the server itself, since on any of these plans elicitation works with MCP servers that support it.